Giving a project tag key a new value, or seeing which values it has, starts from the key's ID and the path /v1/organizations/apps/project_tag_keys/{project_tag_key_id}/values. Posting to the path creates a value typed `BetaProjectTagValue`. A GET on it produces a `BetaProjectTagValuesPageCursor`. In Anthropic's TypeScript SDK the two beta calls are `client.beta.organization.apps.projectTagKeys.values.create` and `client.beta.organization.apps.projectTagKeys.values.list`.

```ts
// POST
client.beta.organization.apps.projectTagKeys.values.create(projectTagKeyID, { ...params })
// GET
client.beta.organization.apps.projectTagKeys.values.list(projectTagKeyID, { ...params })
```